An `anthropic_beta_telemetry_destination` that you import with the Anthropic Terraform provider keeps the request headers it sends to your observability platform, for example that platform's API key. You won't find `headers_wo` in the generated configuration, because the API never returns header values. If you want Terraform to manage the headers, set two arguments in the same apply: `headers_wo` and a new `headers_wo_version`.